**Quickest way to see the requests and responses my TypeScript tool runner exchanges with the Claude API?**

Set the `ANTHROPIC_LOG` environment variable. It turns on the SDK's own logging, which includes request and response detail:

```bash
export ANTHROPIC_LOG=info

# more verbose output
export ANTHROPIC_LOG=debug
```

Three Anthropic SDKs read this variable: Python, TypeScript, and Java. The Go, Ruby, C#, and PHP SDKs don't read it. Keep in mind that failed tools are a separate matter for the tool runner (beta). Outside Python, no SDK logs a tool that throws, so in TypeScript you still catch and log the exception inside the tool function to learn why it failed.